A supervising attorney at a civil rights clinic keeps seeing student letters written like law review notes, with long sentences and terms of art that clients struggle to follow. He wants drafts checked against a consistent standard.

The client-letter skill in the legal-clinic plugin of Anthropic's claude-for-legal repository includes a plain-language check as part of its workflow, alongside matching the letter type to a template. The check asks for short sentences and no jargon, and it enforces a reading level target.

The skill takes its standards from the clinic's configuration file, which it loads at the start:

```
~/.claude/plugins/config/claude-for-legal/legal-clinic/CLAUDE.md
```

That same file supplies the supervision style and clinic contact info, so the attorney can look there to see which plain-language standards his students' routine letters are measured against.